File expiry in the Claude Files API, set in the Anthropic Java SDK through `expiresInSeconds` on `FileUploadParams`, determines when an uploaded file expires. After that point, messages that reference the file fail. It is not a guaranteed-deletion control. Anyone planning to depend on it for data handling should first read the File expiration section of Anthropic's Files documentation. The setting accepts 3,600 to 7,776,000 seconds, counted from the upload, and can't be changed afterward.